# Questions About Missing Chats in the Claude Office Add-in

**Can Anthropic recover my conversations?**
No. The Claude Office add-in keeps chat history, along with uploaded skills, MCP registrations, memory and settings, in browser storage on your own machine. Anthropic holds no backup and cannot restore the data into the add-in. The `export-data` command of the `claude-for-msft-365-install` plugin, in Anthropic's anthropics/financial-services repository, describes how to make your own copy.

**My oldest chats vanished and I changed nothing. Why?**
The add-in's history retains the 50 most recent chats per Office app, and it automatically discards the oldest when storage runs low. If older conversations matter to you, export them.

**My history disappeared on Windows after I signed Office into another account. Is it lost?**
No, this case is reversible. On Windows a different signed-in account means a different profile path, so the add-in reads a different storage bucket. Sign Office back into the original account and the history returns.

**How do I make a copy?**
Run the export script for your platform and give it a destination folder. On macOS:

```bash
(umask 077; ./scripts/export-addin-data.sh --out ~/claude-export)
```

On Windows:

```powershell
.\scripts\export-addin-data.ps1 -Out "$env:USERPROFILE\claude-export"
```

The macOS script takes `--out` and the Windows script takes `-Out`. The resulting folder contains conversation text and sign-in credentials, so keep it where only the people who need it can read it. Both destinations shown here are inside your profile on the device, so move the export elsewhere before any rebuild, reimage or profile cleanup.